Kofi maintains a plugin that ships a few helper scripts in a folder named `bin/`. He wants to offer it on claude.ai, and he would like his release pipeline to catch packaging problems before an upload is turned away.

claude.ai refuses a plugin that has files in its `bin/` folder. Claude Code 2.1.336 (December 3, 2026) added a `claude plugin validate` warning for exactly such a plugin, so Kofi sees the problem when he validates. A plain run gives a warning. With the `--strict` flag, validation fails on such a plugin:

```
claude plugin validate --strict
```

The strict form suits Kofi's pipeline, since a failure is harder to miss than a warning in a log. To clear it for claude.ai, he has to ship the plugin without files in `bin/`.